**Reading User profiles after a customer-paid request**

User profiles (https://platform.claude.com/customers/user-profiles) is the operator's page in the Claude Console. When a Claude API request is paid by the customer through Linked billing, a Claude Platform OAuth beta feature, the page counts it in **Requests** and in **Tokens**. **Your spend** leaves it out. Updates arrive about once an hour, and an individual request can take a few hours to show up.